Claude Opus 4.1 and Claude Opus 4 are retired models that still appear in the pricing of the Message Batches API, each at $7.50 / MTok for input and $37.50 / MTok for output (MTok is million tokens). Their exceptions differ. Claude Opus 4.1 is retired except on Claude Models on Google Cloud (Google managed) and Bedrock, while Claude Opus 4 is retired except on Claude Models on Google Cloud (Google managed).